Claude for Small Business is Anthropic's set of connectors and ready-to-run workflows that puts Claude inside the tools small business owners use. Its fall release brought the package to 43 workflows and added 27 new integrations. In announcing that release, Anthropic reported a finding from the spring Claude SMB Tour: half of the owners it surveyed there named data security as their biggest hesitation about using AI. The company followed the finding with a description of how the product's controls work.